# Anatomy of a browser tool use block in the Claude Messages API

A tool use block is the object that represents one tool call in the Claude Messages API. Five tools of the browser toolset, `left_click`, `left_click_drag`, `left_mouse_down`, `left_mouse_up` and `list_tabs`, each have their own block type, and the five types are built alike.

`BrowserListTabsToolUseBlock` illustrates the layout. It belongs to `list_tabs`, the tool that lists all open tabs and gives the tab_id, title and URL of each.

| Field | Value in `BrowserListTabsToolUseBlock` |
|---|---|
| `type` | `"tool_use"` |
| `id` | A string matching `^[a-zA-Z0-9_-]+$` |
| `caller` | A `ToolUseCaller` |
| `input` | A `BrowserListTabsInput` |
| `name` | `"list_tabs"` |
| `toolset_name` | `"browser"` |

Moving to another of these tools changes `name` and the input type. `BrowserLeftClickToolUseBlock`, for instance, carries `name: "left_click"` and a `BrowserLeftClickInput`, while `type` and `toolset_name` keep the same values. The `id` pattern permits letters, digits, underscores and hyphens.

The `caller` field records where the call came from. A `ToolUseCaller` indicates which party invoked the tool: the model directly, or a server tool acting on the model's behalf.

Separate from the blocks, each tool has an object holding its config overrides. For `list_tabs` it is `BrowserListTabsConfig`. The mouse tools use `BrowserLeftClickConfig` (`left_click`), `BrowserLeftClickDragConfig` (`left_click_drag`), `BrowserLeftMouseDownConfig` (`left_mouse_down`) and `BrowserLeftMouseUpConfig` (`left_mouse_up`).